Theo, an indie game developer, pasted the URL of his own private repository into Claude and got this message in the **Add content from GitHub** dialog: **Claude cannot access that resource. If you know that it exists, you may first need to grant or request access here.** He knows the repository exists, since he pushed to it that morning.

Claude's GitHub integration shows this message when someone picks or pastes a private repository that Claude hasn't been given access to. The word **here** in the message is a link. It opens the Claude GitHub App installation page on GitHub, where Theo can grant Claude access. Once access is granted, he returns to Claude and picks the repository again.